Cutting off a departing member takes two removals when Claude itself signs people in to a connector. Taking the person out of the Claude organization halts Claude's sign-ins for them, and the admin should also remove them from the connected service. A session already open continues until the connector's access token is revoked or expires. This applies to Claude-issued auth, a beta option of Enterprise-managed auth on Team and Enterprise plans.